**Two mirror-image thinking error messages**

Both of these Claude API messages accompany a 400 `invalid_request_error`, and each reveals which kind of model received the request.

```text
"thinking.type.enabled" is not supported for this model. Use "thinking.type.adaptive" and "output_config.effort" to control thinking behavior.
```

The text above means that extended thinking was requested from a Claude 4.7 or later model.

```text
adaptive thinking is not supported on this model
```

This second one means that `thinking: {"type": "adaptive"}` reached a model supporting only extended thinking, that is, Claude 4.5 or earlier.